# Worked example: the boot-time key flaw in Booz Allen's Project Glasswing work

Anthropic reported on October 6, 2026 that security teams at Booz Allen and Comcast had used Claude Mythos-class models through Project Glasswing, its limited access program for critical infrastructure defenders, to find, validate and fix vulnerabilities their existing scanners missed. Anthropic says models like Claude Mythos piece together code, configuration and live application behavior, exposing single-file bugs as well as vulnerabilities that appear only when components interact. One Booz Allen case shows such tracing.

**The design.** Code runs when a device first powers on, before the operating system loads. It decides whether the device should lock itself or erase its data, relying on a security key stored on the machine.

**The flaw.** The key was left unprotected. The operating system it was meant to restrain could swap in an attacker-controlled key and then feed the machine instructions it would trust.

**The consequence.** An attacker could hold off the lock-or-erase step indefinitely, so a lost, stolen or compromised device would stay fully accessible.

**Three missed chances to lock the key:**
1. When the key was first saved, the setting that would have protected it was switched off.
2. The code that wrote the key to hardware passed the setting along without correcting it.
3. A separate safeguard that could have locked the key afterward was never turned on.

**The trace.** A Claude Mythos-class model followed that single setting through two different programs written in two different languages, then confirmed that nothing ever locked the key.

Speaking of the work generally, Sahil Sanghvi, Vice President of AI Engineering at Booz Allen, called Mythos "surprising in its ability to reason across boundaries," and said it helped connect application behavior, configuration, identity, permissions and deployment context into coherent security hypotheses.